**Explaining "open" to a new hire at a subtitling service**

A subtitling service's agent on Claude Managed Agents translates captions in the background while it answers editors. A new engineer assumes that background work is over once the agent's code has run to completion, and a colleague corrects him.

The session uses async tools, in beta on select models, where the agent writes short scripts that call its tools. The word "open" has a precise meaning for both:

- A **call** is open until it has a result.
- A **script** is open until the server ends it, or until its code has completed and none of its calls is open.

Suppose a script starts a Korean and a Spanish translation, and its code completes with only the Spanish result back. The Korean call is open, and so the script is open too, unless the server ends it.